**Q: My C# renderer for Claude beta replies already covers the seven tool-result variants and the three MCP ones. The union has 18. What's left on my list?**

Eight remain. `BetaContentBlock`, the discriminated union that makes up `BetaMessage.Content` in the Anthropic C# SDK, can also be narrowed with `TryPick*` to `Text`, `Thinking`, `RedactedThinking`, `ToolUse`, `ServerToolUse`, `ContainerUpload`, `Compaction` or `Fallback`. Seven non-MCP tool results, three MCP variants and these eight add up to the full 18.

Two pairs need separate branches: `Thinking` and `RedactedThinking` are distinct variants, as are `ToolUse` and `ServerToolUse`. Since you're rendering, treat `Compaction` differently from the rest. The `Content` of a `BetaCompactionBlock` can hold secrets, so don't show or log it. It is null if compaction failed.